**Claude no longer reads it, yet it still has to be sent**

Pruning expired reminders from a stored conversation looks like harmless tidying, but on Claude models with preserved thinking it invalidates the thinking that came after them, and so does changing their wording. Leave each one in `messages` unless its text is something that has to be removed. No pruning is needed to stop Claude from reading one: the Claude API hides it once the next user message appears, even a message with only `tool_result` blocks. That applies to turn-scoped system messages, the beta feature set with `clear_at: "next_user_message"`.